Closing or deleting a Claude account ends the ability to open the artifact links in exported data, so anything worth keeping has to be saved first. A person who counts on the export emailed at the closure of a personal account will get no artifact copies from it, and any artifact links that it happens to list can't be trusted to work.